**Claude on my phone: iPhone only? Typing only?**

*I'm on Android and usually walking between meetings, so thumb-typing long prompts isn't realistic. Is there an app for me, and can I talk to it?*

There is, and you can. The Claude Mobile Apps run on both iOS and Android, so an Android phone is fine. For times when typing is awkward, the mobile apps offer two voice-related features: voice mode and dictation. They also offer widgets and shortcuts. In total, that's two platforms (iOS and Android) and four mobile features worth trying after you install: voice mode, dictation, widgets and shortcuts.